Cohorts are how Faraday, a customer context platform, represents populations. With the Faraday connector listed in the Claude marketplace, Claude can define a population as a Cohort, building it from behavioral and demographic predicates, which are conditions on behavior and demographics. In doing this, Claude can draw on Faraday's consumer-data catalog. The work happens inside the user's Faraday account and is directed in natural language.